A prompt writer rewrites the instructions for an app-building agent, gets the change merged, triggers a new build, and sees the old instructions still in effect. His team uses Anthropic's Long-Horizon Coding Agent Demo, the archived riv2025-long-horizon-coding-agent-demo repository made for AWS re:Invent 2025.

In this demo the prompts are baked into the Docker image by one line of the Dockerfile:

```dockerfile
COPY prompts/ ./prompts/
```

The onboarding guide spells out the consequence: any prompt change requires a Docker image rebuild and push, and just merging to `main` does nothing. He needs to rebuild the image, using `--platform linux/arm64` as the demo requires for every build, and push it. For other kinds of change, the guide points to the Deploying Changes table in `CLAUDE.md`, which lists what requires a rebuild and what does not.